**Q: I came across a Cloudflare entry while browsing plugins in the Claude marketplace on claude.com. I'm pretty new to all this, so what is it actually meant to help me do, and how does it go about it?**

The Cloudflare plugin in the Claude plugin marketplace is for building, testing and deploying applications on Cloudflare. Its listing names two means of doing that: platform guidance Skills, which give guidance on the Cloudflare developer platform, and the Cloudflare MCP server. The listing's own description reads: "Build, test, and deploy applications on Cloudflare with platform guidance Skills and the Cloudflare MCP server." Deployment is therefore one of three stages it addresses, alongside building an application and testing it.